**Removing `claude.exe` and its `Path` entry on Windows**

An entry ending in `.local\share\claude\bin` in the Windows user `Path` variable is the one Claude Code's installer added, and it can be deleted by editing that variable under **System Properties > Environment Variables**. The executable and the folder of version files are deleted in PowerShell:

```powershell
Remove-Item -Path "$env:USERPROFILE\.local\bin\claude.exe" -Force
Remove-Item -Path "$env:USERPROFILE\.local\share\claude" -Recurse -Force
```

These steps make up the uninstall procedure for a native installation of Claude Code on Windows.